**A customer's blind review of Claude Fable 5**

Claude Fable 5 was described as feeling "materially different" by a customer quoted on Anthropic's Claude for legal teams page. The customer reported that its lawyers compared redlines, the marked-up edits proposed to a document, in blind review. In that review, the customer said, the redlines from Claude Fable 5 "matched or beat our current model every time."